To finish connecting, your connector's authorization server sends the browser back with two values: its own authorization code and the `state` that Claude supplied. The destination is the `redirect_uri` in Claude's request, provided that the request was saved under 30 minutes ago. The contents of the permission form should not travel with the browser to the client, and a 307 would send them. For sign-up with Claude from a connector, a Beta Service, every redirect after the form therefore uses status 302 or 303.